Stripe, Xero, and Expensify are finance integrations in Claude for Small Business, each described by a partner statement in Anthropic's announcement of new workflows and integrations. The Stripe statement says it helps owners delegate financial work such as monitoring cash flow and following up on invoices "while staying in control of every decision." Xero, according to its statement, gives owners a real-time source of truth on their numbers right in the conversation. The Expensify statement says it codes and matches transactions the moment they hit and catches anything outside policy.